**How does the playground skill in claude-plugins-official recommend keeping the controls, the preview and the prompt in sync?**

It uses one shared `state` object. Every control writes to it, and every render reads from it. When a control changes, it calls `updateAll()`, which refreshes both outputs of the playground, the single HTML explorer that Claude builds:

```javascript
const state = { /* all configurable values */ };

function updateAll() {
  renderPreview(); // update the visual
  updatePrompt();  // rebuild the prompt text
}
// Every control calls updateAll() on change
```

Here `renderPreview()` updates the visual preview and `updatePrompt()` rebuilds the text that the user copies back into Claude. Anthropic's playground skill calls this its state management pattern.